**Does fallback credit apply if I retry on Claude Opus 5.5 myself?**

*We handle refusals in our own code: when Claude Opus 5.6 returns `stop_reason: "refusal"`, we resend the request to an older model. I'd like to send those retries to Claude Opus 5.5. Does fallback credit cover that model, or just the earlier ones?*

It covers Claude Opus 5.5. Fallback credit is the feature for developers who write the retry themselves instead of using server-side fallback, where the retry is done for them. For a request that Claude Opus 5.6 refused, fallback credit applies to three models: Claude Opus 5.5, Claude Opus 5, and Claude Opus 4.8.

Those are the same three models that server-side fallback can retry on, so any of them is a covered target for your own logic. Fallback credit is in beta.